A growth marketer asks Claude whether the "website visitors" outreach campaign led to any deals, unaware that the workspace holds three lists with almost the same name. In the roi-attribution skill of the Common Room plugin, such a campaign is called a play, and a play is a segment.

To find it, the skill has Claude call `list_objects` with objectType `Segment` and apply a `stringFilter` on `segmentName` using `like`. A loose name match can return more than one segment, and the skill notes that near-duplicate names are common. It therefore tells Claude either to ask which segment the user means or to state which one it used, so the marketer knows which segment her deal figures describe.